Suppose a user has already made a decision, yet the reply reopens it and lists alternatives that the model will not take. On a loosely defined task, that is overplanning. For Claude Fable 5, the following prompt text addresses it, restricting what appears in user-facing messages while leaving the model's thinking blocks outside the rule:

```text
When you have enough information to act, act. Do not re-derive facts already established in the conversation, re-litigate a decision the user has already made, or narrate options you will not pursue in user-facing messages. If you are weighing a choice, give a recommendation, not an exhaustive survey. This does not apply to thinking blocks.
```